**"Claude Platform on AWS" is just another name for Bedrock, right? So no image URLs there?**

They are separate platforms with different image rules. Claude Platform on AWS has the same vision availability as the Claude API: both the Messages API and Claude Managed Agents, all models, and no footnoted restrictions. Amazon Bedrock is the one that limits image sources to base64-encoded data.

One thing can still block URL sources on Claude Platform on AWS. An organization admin can turn off **Allow images and PDFs by URL** on the **Capabilities** page of the Claude Console. The setting is on by default. While it is off, a Messages API request containing an image with a `url` source fails with the error code `organization_media_urls_disabled`, and base64 and `file_id` sources keep working.